Retention for local session transcripts, the Compliance API's transcripts of sessions on users' machines, has three possible values. The default, set by Anthropic, is 6 years. An organization that sets a finite custom conversation retention period gets that period instead, even if it is shorter than 6 years. Organizations with HIPAA readiness enabled have 30 days. Lengthening a custom period later does not restore transcripts that have expired, so export each transcript you must keep past the period before it runs out.